Entra Workload Identity on Azure Kubernetes Service (AKS) yields tokens with a shorter life than the managed identity path does. The Microsoft Entra token that an AKS pod gets from the `client_credentials` exchange, and then presents for Claude API Workload Identity Federation, defaults to a random window of 60 to 90 minutes between `iat` and `exp`. Managed identity tokens carry up to 24 hours. A tenant token-lifetime policy or Continuous Access Evaluation (CAE) can extend the AKS lifetime beyond that default.